**Q: During an incident I'd rather DM Claude in Slack and keep the noise out of the channel. Any downside?**

Yes. A direct message with Claude in Slack runs on your own claude.ai seat with your limits, not on the channel's Claude Tag setup. Claude Tag is @Claude living in your channels, with an identity and credentials provisioned by your Claude org Owner, and its channel work bills to an organization usage balance. Anthropic's On-Call Kit therefore advises doing on-call work in the channel itself, because that is where the connections and the audit trail live.